**True or false: what follows a pause request on self-hosted Claude Managed Agents**

Each statement below concerns an agent that was paused on a self-hosted server with this request, which authenticates with the server API key:

```bash
curl "$ANTHROPIC_BASE_URL/v1/agents/agent_local_011CYm1BLqPXpQRk5khsSXrs/pause" \
  -sS \
  --fail-with-body \
  -X POST \
  -H "x-api-key: $ANTHROPIC_API_KEY" \
  -H "anthropic-version: 2026-10-21" \
  -H "anthropic-beta: managed-agents-2026-04-01"
```

**"Every request for the agent's sessions is now rejected."** False. New sessions, messages, and tool confirmations fail with a `400` whose `error.details.error_code` is `agent_paused`. Tool results still go through, provided that the request has no interrupt in it.

**"Another agent can be affected."** True. A coordinator that lists the paused agent as a subagent gets the same `agent_paused` error for its new sessions.

**"A Java service that reads session status keeps working unchanged."** Not reliably. Sessions that haven't ended report `status` as an object like the agent's rather than as a string. The Java SDK can throw an error on reading it, and so can the C#, PHP, Ruby, and Rust SDKs. In C# and Go the field is spelled `Status`.

**"Once the agent is `paused`, nothing of it is running."** False. That status is limited to what the server has recorded about the agent's own sessions, and some work can continue. Inspect your containers or pods directly.

**"Code inside a sandbox can help it outlast the pause."** True. Such code can force-stop the sandbox's work item, and a sandbox whose work item was force-stopped can remain after `paused`. The same holds when the worker lost contact with the server, or when the session is terminated, archived, or deleted.